Sailors plan coastal passages with a route-planning assistant. When a simple day trip turns into a tricky multi-leg voyage, the developer would like a button that moves the ongoing conversation to another model.

Claude Managed Agents does not allow that. The agent's model configuration is fixed for the lifetime of a session, and this includes its `inference_geo` pin, the inference geo set inside the `model` object. Among agent-configuration fields, `sessions.update()` changes only `tools` and `mcp_servers`.

A different model has to be chosen when a session is created, with `agent_with_overrides` (Python):

```python
session = client.beta.sessions.create(
    agent={"type": "agent_with_overrides", "id": agent.id,
           "model": "claude-opus-5-6"},
    environment_id=environment_id,
)
```

This override replaces the agent's `model` object in full. Without `effort`, it runs at that model's default effort level, and without `inference_geo`, it clears the pin and follows the workspace's default inference geo.